An analyst at an advisory firm is building a pitch and needs the partners' profiles, a page of the firm's past deals and a standard credentials slide. Those pieces already exist, but hunting for them in old files takes an afternoon.

With the auxi plugin from the Claude marketplace, Claude can insert three kinds of material into an open PowerPoint deck: team bios, deal tombstones and slides from the organization's content library. One condition comes first. An admin must have set up the organization's content library in auxi; without that setup, inserting bios, tombstones and library slides is not available. If the analyst's firm has not done it, the next step is to ask an admin. The plugin's general requirements also apply: an active auxi license and PowerPoint with the auxi add-in installed, running and signed in, with a presentation open.